**`assetRunningQueueFifo` in TRES Finance**

`assetRunningQueueFifo` is a field available on `FifoCostBasisQuery` in TRES Finance, related to raw inventory queue details. The tres-cost-basis skill of the TRES Finance plugin for Claude Code notes that it returns large JSON blobs. For that reason the skill says queue data is best viewed through the TRES dashboard or via the exported reports COST_BASIS_STACK_PER_ACCOUNT, which groups lots by wallet, and COST_BASIS_STACK_PER_ASSET, which groups them by asset.